The weekly status email at a mobile puzzle-game studio has a draft line reading "all access captured and confirmed correct", generated whenever the cryptographic check on Anthropic's access records passes. A developer reviewing the template doubts the wording.

The doubt is justified. The check runs against Claude Platform's transparency log, a beta part of Access Transparency that is available to eligible customers. The log provides tamper evidence: it proves only that what Anthropic committed to it has not changed since. It does not prove that every access was recorded, or that a recorded event accurately describes the access. It also changes neither what Access Transparency covers nor when events arrive.

The developer rewrites the line as "events committed to the log are unchanged since our last saved checkpoint", a checkpoint being the signed statement of the log's size and root hash that the studio keeps.